**Knowing when to mark a review ticket done**

A meal-planning service tracks each Anthropic review request in its ticket system. After submitting findings, the operations lead leaves tickets open and waits for some acknowledgment. The developer wants a signal that code can check.

The Safety Cases API (beta, part of the Compliance API) provides it in the reply to the submission itself. When an organization responds to a Safety Case, which is a case Anthropic sent for investigation, a 200 result carries the closed Safety Case. Its `status.reason.type` is `responded`, and this confirms that Anthropic has received the response.

With the Python SDK, the ticket automation can check that field:

```python
client = anthropic.Anthropic(api_key=os.environ["ANTHROPIC_ADMIN_KEY"])

case = client.beta.compliance.review.cases.respond(
    "rvc_01Hq3Zt8KpWv5NcR2yLbXs7D",
    determination="no_violation",
)

if case.status.reason.type == "responded":
    print("Anthropic received the response")
```

The ticket can be closed at that point.